Right after saving a new credential for Claude, support operations admin Rosa gets a message: "Can we use it in our channel yet?" She would like to answer without running a trial request in Slack.

Claude Tag shows the answer on the connector's page, which opens after she clicks **Connect**. A connector is Claude's own credential for a tool, and its page has an **Access from** table. The line under the new credential's name reads one of two ways:

- **On for all of Slack.** The credential applies everywhere.
- **Not assigned yet. Choose where Claude can use it.** The credential is waiting for the admin to pick its places under **Assign access**.

Rosa sees the second line, so the answer is "not yet." She chooses the support channel under **Assign access** on the same page.